Consider a Claude Managed Agents session with a budget amount of "500", meaning $5, since amounts are in cents. The session spends up to that budget, pauses, and one webhook notification goes out. No second notification follows for that same value. After you raise the budget to "1000" ($10), reaching the new limit can produce another one. The beta webhook event behind this is `session.budget_reached`.